**Claude Tag schedules and UTC**

Claude Tag schedules run in UTC. For that reason, the Slack message that sets up recurring work for Claude should state the timezone along with the day and time. In this prompt, the word "Pacific" does that job:

```text
@Claude every Friday at 3pm Pacific, post a digest of this channel: what closed this week, what's still open, and what hasn't moved in five days. Skip anything with a ✅ reaction.
```